For a language-learning app, a developer writes a helper that picks the text and the tool calls out of each Claude response and appends those two pieces to `messages`. The app generates long audio lessons with async tools on the Claude Messages API, answering the slow call with `status: "running"` and sending the finished result in a later request.

That helper drops anything it doesn't look for. A response can have thinking blocks as well as `text` and `tool_use` blocks, so the loop should store each response's whole `content` in `messages`, unfiltered.

Anthropic's sample Python async tool loop does this, even though it doesn't set the `thinking` parameter. Storing and displaying are separate steps there: the full `content` goes into the history, while only `text` blocks are printed.